**Messages in `delivery_health.traces.last_error`**

`delivery_health.traces.last_error` describes the latest failed span delivery to a Claude API telemetry destination, an OpenTelemetry endpoint registered by an organization. Example messages are `temporary DNS failure`, `TLS failure`, `timeout`, `connection failure`, `invalid address`, `HTTP error (status 503)` and `redirect (status 301)`. The message `invalid address` covers two cases: a hostname that doesn't exist and an address that isn't publicly routable. The text never includes the endpoint's response body, a header value, a network address or TLS details.